**Q: I'm new to this and our sales come in through several systems. Which one does growth-pulse use for what?**

The data-sources reference of growth-pulse, a skill in Anthropic's Small Business plugin, gives each revenue system a best use:

- **QuickBooks** is best for realized revenue, the number that ties to the books.
- **Stripe and PayPal** are best for settlement timing, fees, refunds and subscription revenue.
- **Square** is best for in-person and per-location revenue.
- **Shopify** is best for order counts, SKU-level revenue and repeat purchase rate.

These totals are not meant to be added together. The skill tells Claude to pick one system as the revenue source for each pulse, the growth brief it writes, and QuickBooks takes that role when it is connected.